# Default sharing settings for skills in Claude organizations

Besides provisioning skills from the top down, Claude Team and Enterprise organizations can let users pass skills and plugins to each other. Two independent toggles govern this. **Skill sharing** covers sharing with specific colleagues, and **Share with groups** covers sharing with an entire group. Whichever route is used, the item lands in the recipient's **Shared with you** section of the skills list. Neither toggle decides whether users may add items to the organization library; the **Publishing** setting does that.

The starting state depends on the organization. Skill sharing is on by default for Team plans and for Enterprise plans that haven't set a skills preference. Share with groups begins switched off, and an admin can enable it. Organizations with HIPAA readiness or other regulated configurations start more conservatively: skills and skill sharing are both off by default, and an admin can enable them in the "Policy" tab of Organization settings > Plugins & skills.

A stricter case arises when the Primary Owner applies the HIPAA configuration to Claude Code (local mode) and Cowork (local mode). Applying it switches off **Skills**, which stays off until an Owner turns it on in the "Policy" tab. It also switches off **User-created skills**, the setting that lets members create their own skills, and members can't create skills until an Owner re-enables it in the same tab. Group sharing differs from these two. Elsewhere it is merely off by default, but under this configuration members can't share skills with a group, and no setting makes that possible.